Both problems surfaced on the same afternoon at a solar-panel installer: someone outside the team may have had access to the cluster, and an automation key was stored on it. The developer who maintains the site-survey MCP servers needs to know which to handle first.

Those servers use a research preview MCP tunnel in Claude Enterprise whose page shows a **Beta token**. The same order holds if the page says "Use connect tokens for this tunnel."

1. An Owner revokes each active Tunnels API key on the **Tunnels** page, with **Manage keys** under **Tunnels API**.
2. For a possibly exposed cluster, host or Owner's account, follow the procedure for a compromised MCP tunnel, which includes the check of each tunnel.
3. For the exposed key, treat each tunnel's Beta token as exposed.

To check a tunnel on a release before 3.0.0, ask the Anthropic account team, and revoke no certificate until then.